Parcha, a compliance company serving banks and fintechs, selected the Claude Agent SDK after two years of building with Claude models. Anthropic's customer case study says the decision rested on proven results and deep familiarity with its capabilities. The Parcha team chose Claude specifically for its extended reasoning capabilities and reliability, which the case study describes as critical factors for compliance applications where errors have regulatory consequences.